Three classmates pool their professor's old Contracts exams and get back an analysis suggesting which topics matter most. One of them, Jae, proposes skipping everything that ranked low, since the analysis seems to say what will be on the final.

The group ran `/law-student:exam-forecast`, a skill of the law-student plugin in Anthropic's claude-for-legal repository that analyzes past exams from the same professor and forecasts the upcoming one. Its output uses the marker `[UNCERTAIN — framing]`, which notes that a forecast is a weighting for study time and is not a prediction. Jae's plan reads the forecast as a prediction, which is the reading the marker warns against. The group can give more hours to heavily weighted topics, but a low weighting does not tell them a topic will be absent from the exam.